A fitness-coaching app wants a side-by-side view of how a training plan note evolved under its Claude Managed Agents coach. The developer lists the note's past states, gets IDs and change types back, and finds no text to display.

This is the default for memory versions, the immutable snapshots that a Managed Agents memory store (public beta) creates on each change to a stored file. The version list returns metadata only unless asked for more. Adding `view="full"` includes each version's `content`, so the comparison screen can get the text from the list itself.

In the Python SDK:

```python
for v in client.beta.memory_stores.memory_versions.list(
    store.id, memory_id=mem.id, view="full"
):
    print(v.id, v.operation)
    print(v.content)
```

A screen that needs only a timeline of IDs and operations can omit `view` and use the metadata-only response.